Running `drop_block_probe.py` with `--dry-run` validates a capture of Claude API requests, prints the plan and sends nothing. Its output includes the number of thinking blocks that the probe will replay. Count the `thinking` blocks in the captured assistant turns this way ahead of any preserved-thinking replay, because the check that matches earlier reasoning to its conversation has no work to do without them.

```text
python3 shared/preserved-thinking-migration/drop_block_probe.py captures/ --dry-run
```